Students using a tutoring app submit programs, and a custom tool grades each one against a large test suite. Grading takes four minutes, and for that whole time Claude Sonnet 5.5 can't respond to "what does recursion mean?" because it is stuck behind the unfinished call.

Async tools on the Claude Messages API address exactly this freeze. The application doesn't hold the conversation until grading ends. It answers the grading call immediately with a `tool_result` block whose `status` is `"running"`, and Claude keeps working. Once the suite finishes, the application sends the real grades in another `tool_result` block for the same call. The feature is stable and supports select models, Claude Sonnet 5.5 (`claude-sonnet-5-5`) among them. The app itself still runs the grading job and delivers its outcome.